Project sharing in Claude is available on Team and Enterprise plans. A project holds reusable files and instructions, and sharing it lets everyone work from the same material, such as stage definitions. Your chats in the project are not shared along with it. Teammates can open its files, however, so leave out any customer file they shouldn't see. If a Project coordinator switch appears when creating the project, it must be off for sharing.